**Which bounds survive in a Claude structured outputs schema?**

*Product listing: price above zero, at most five tags, title under 80 characters.*

Each type behaves differently.

- **Numbers:** constraints such as `minimum`, `maximum` and `multipleOf` return a 400 error, so the price bound has to come out.
- **Arrays:** `minItems` with a value of 0 or 1 is the only supported constraint. Other array constraints, including a cap of five tags, return a 400 error.
- **Strings:** the Claude API accepts `minLength` and `maxLength` without enforcing them, so check the title's length in your own code.

These limits hold for JSON outputs and for strict tool use (`strict: true` on tools). Claude 5.5 and earlier models differ in some rules and limits.